An in-house lawyer has spent three weeks interviewing witnesses about a workplace complaint, and her notes sit in an investigation log. She now has to turn that record into a written memo and does not want to start from a blank document.

The Employment Counsel plugin (`employment-legal`) in Anthropic's claude-for-legal GitHub repository includes a skill for this job, `/employment-legal:investigation-memo`. It drafts the first cut of the privileged investigation memo from the investigation log. If she interviews one more witness later and adds that data, the same skill updates the existing draft.

```
/employment-legal:investigation-memo [matter name]
```

What she gets back is a draft. The plugin describes every output as a draft for attorney review and not a legal conclusion, so she still reviews, verifies and decides.